**My daughter is a student with plenty on her plate already. What is Claude Academy's AI Fluency for Students course supposed to prepare her for?**

The course aims to prepare students for a future in which AI fluency is essential. AI Fluency for Students defines that fluency as using AI effectively, efficiently, ethically, and safely, and its first lesson sets out to help her explain why this is an essential skill for students. The course concentrates on enduring principles for deciding when and how to use AI, not on temporary tips or specific tools. Its topics include the 4D Framework, learning with AI as a partner, career planning, and what it means to be "the human in the loop."